A subdirectory CLAUDE.md is a CLAUDE.md file located below the folder where a Claude Code session was started. It loads on demand rather than at session start: `app/api/CLAUDE.md`, for example, loads when Claude reads a file under `app/api`. Its context cost is low. After Claude Code compacts the conversation, the file is lost until that subdirectory is touched again, which is the same compaction behavior that path-scoped rules have.